**Runbook: replaying a tool-using Claude agent at different effort levels**

This runbook covers an inventory agent built on the Claude API whose tools can look up stock, adjust quantities and place supplier orders. The goal is a sweep: replaying saved requests at several values of `output_config.effort`, the setting that governs thinking and tool-call depth on models that expose it.

**1. Isolate the tools that write.** A replay executes tools. The ones that adjust quantities or place orders mutate real state, so stub them or aim the replay at a scratch environment before the first request is sent. Where neither option exists, restrict the sweep to requests that are safe to replay, such as pure stock lookups, and record that restriction in the results. A production mutation is never an acceptable price for a sweep.

**2. Confirm which levels are usable.** Read the `thinking` setting that the agent's code sends. Certain `thinking` settings cause the top effort levels to be rejected with a 400 error, so the model's list of effort levels is not sufficient. Select only the levels that the model accepts together with that setting.

**3. Check the sample for difficulty.** Include at least one case that the team knows is hard, for example a reorder spanning several suppliers. Curves come out flattest on easy tasks, so a sample without hard cases can hide what higher effort contributes.

**4. Freeze everything else.** Use one model for every run, and make the requests byte-identical except for the effort value:

```json
"output_config": {"effort": "medium"}
```

**5. Open a new session per level.** Altering top-level effort mid-session invalidates the prompt cache, which skews the comparison.